"Can we clear out this certificate at lunchtime and see what happens?" asks an administrator at a ferry operator, where staff use Claude to read crew rosters from an internal server.

On an MCP tunnel in Claude Enterprise, that experiment has an instant cost. The entry is a certificate authority (CA), and once a CA is revoked, requests fail immediately on any install of the tunnel stack that still uses it. They keep failing until an Owner adds that CA again or the team replaces it.

Adding it back is not always allowed. If the CA's private key could be exposed, never add that CA again, which leaves replacement as the way to restore service. An intruder who holds the connect token and a certificate's private key can run a proxy that Anthropic trusts and read your requests.